Two sister apps for amateur astronomers share one prompt that explains tonight's sky. Since the start of December 2026, the mobile app gets failures from `claude-sonnet-4-5` on the Claude API, while the desktop app, which goes through Amazon Bedrock, keeps answering. The developer suspects a bad API key.

The platform explains the split. Anthropic deprecated Claude Sonnet 4.5 on September 30, 2026 and retired it on Anthropic-operated platforms, including the Claude API, on November 30, 2026. The retirement included `claude-sonnet-4-5-20250929` and the dateless ID `claude-sonnet-4-5`, so swapping one for the other fixes nothing. Amazon Bedrock is partner-operated and sets its own schedule, and the model remained available there on `bedrock-runtime` as a deprecated model, meaning functional but no longer recommended.

The mobile app needs the recommended replacement, `claude-sonnet-5-6`. For the desktop app, the date to watch is in the Amazon Bedrock (`bedrock-runtime`) model table.